**Q: I got `media_download_failed` from the Claude Messages API. I assume it's a network blip, so a retry loop with backoff should clear it, right?**

No. In the Claude Messages API, `media_download_failed` is an HTTP 400 error meaning that one or more images or documents in your request could not be downloaded from their URLs, and trying again is not expected to help. The request itself has to change first. Look at `paths`, which identifies the blocks that failed, and choose one of three fixes for each: correct its URL, send its content another way, or remove the block. Once every listed block has been dealt with, retry the request.